Notebooks, jobs, schedules and catalog DDL (data definition language statements) are the Databricks assets that one Oracle plugin says it can move to Oracle AI Data Platform (AIDP). Oracle's description on claude.com states that the migration is automated and that the plugin handles the planning as well as the execution. That plugin is Oracle AI Data Platform Workbench Databricks Migrator.